Someone using the Code tab in Claude Desktop follows the fetch of server-managed settings through conversation lines: the load warning appears on sending a message, and each change in fetch state adds a line. A fetch still running when the session proceeded produces `Remote managed settings are still loading`. One that finished with no answer produces `Remote managed settings did not load`. Settings that arrive after such a warning produce `Remote managed settings have now loaded`, followed by text stating whether a remote policy applies.